To answer questions about the team's database, Andrei runs queries himself and pastes the rows into Claude Code. He has written a small Node script that exposes the database as tools and wants it to travel with the team's plugin.

An MCP server gives Claude tools from an external system, and a Claude Code plugin declares one in `.mcp.json` at the plugin root. This declaration starts a local server from a script inside the plugin:

```json
{
  "mcpServers": {
    "db": {
      "command": "node",
      "args": ["${CLAUDE_PLUGIN_ROOT}/server.js"]
    }
  }
}
```

The key `db` names the server. In a plugin called `my-plugin`, it appears in `/mcp` as `plugin:my-plugin:db`, so that is the entry Andrei looks for after he runs `/reload-plugins` or starts a new session.